**The `recurrence` object for a weekly Zoom series**

The `recurrence` object is the part of a Zoom create-meeting request that defines how a series repeats. In the meeting lifecycle example of the Zoom plugin (`partner-built/zoom-plugin` in Anthropic's knowledge-work-plugins GitHub repository), the weekly version has four fields. `type: 2` means weekly, and `repeat_interval` is set to `1`. `weekly_days` is a comma-separated string of day numbers, `'1,3,5'` in the sample. `end_times` is the number of occurrences, which the sample sets to 20.

```javascript
recurrence: {
  type: 2,  // Weekly
  repeat_interval: 1,
  weekly_days: '1,3,5',
  end_times: 20  // 20 occurrences
}
```